**Q: Another agent told me that it finished a task. I use XMemo with Claude. Can Claude check that claim against what we planned?**

The XMemo plugin for Claude has a skill for this, called `audit-progress`. XMemo is a user-owned memory that Claude shares with other AI tools, and this skill audits implementation or project progress against four things: the approved XMemo plan, the checkpoint, the decisions, and the current evidence. The plugin's marketplace listing names your situation as one of the intended cases, saying to use the skill when Claude must verify another agent's completion report. The checkpoint in that list is the saved working state of a project, which the plugin's separate `checkpoint` skill creates.